**Q: My GitHub account has write access to our private plugin repo, yet the portal complains that "The Claude GitHub App can't reach this repository." Isn't my own access enough?**

For a private repository, your push access is only one requirement. The developer portal for Anthropic's directory (claude.ai/directory/manage) also needs the Claude GitHub App to be installed on the repository and connected to your Claude organization. When it isn't, the portal shows **The Claude GitHub App can’t reach this repository** along with an **Install the Claude GitHub App** link. Follow the link, install the app, and then validate the plugin again. You also have to agree to the source upload before the portal will read the private repository.